Three address fields sit on Kenji's screen, and each seems to want his test address in a slightly different form. He is a product engineer at an online tutoring startup, registering a first in-meeting app. The Hello World Zoom App quick start from the Zoom plugin for Claude settles it. In the Zoom Marketplace, he opens his app, goes to the Feature tab, and under Zoom App enters values built from his ngrok tunnel address. With the placeholder `abc123.ngrok.io`, they look like this:

- **Home URL**: `https://abc123.ngrok.io`
- **Redirect URL**: `https://abc123.ngrok.io/auth`
- **Domain Allow List**: `abc123.ngrok.io`

The Home URL is the plain https address. The Redirect URL adds `/auth`, the same value as `ZOOM_APP_REDIRECT_URI` in `.env` and the path of the server's OAuth callback route. The Domain Allow List takes only the hostname, with no `https://` in front.